With an Agent Skill's ID already in hand, such as `skill_01AbCdEfGhIjKlMnOpQrStUv`, there is no need to list everything in the Claude Platform workspace to inspect it. A direct lookup reports the Skill's `display_name`, its `created_at` value and its `latest_version_id`. The Claude Python SDK performs that lookup through `client.skills.retrieve()`.

```python
client = anthropic.Anthropic()

skill = client.skills.retrieve(skill_id="skill_01AbCdEfGhIjKlMnOpQrStUv")

print(f"Skill: {skill.display_name}")
print(f"Latest version: {skill.latest_version_id}")
print(f"Created: {skill.created_at}")
```